**Q: I assumed I'd plug my Anthropic model into LlamaIndex's multimodal completion program with a parameter called `llm`. Is that the right name?**

The name shown in the Claude Cookbook's LlamaIndex multi-modal notebook (Python, published March 8, 2024) is `multi_modal_llm`. The notebook first creates an instance of `AnthropicMultiModal`, LlamaIndex's class for image reasoning with Anthropic models, setting `max_tokens=300`. It then hands that instance to `MultiModalLLMCompletionProgram.from_defaults`:

```python
anthropic_mm_llm = AnthropicMultiModal(max_tokens=300)

llm_program = MultiModalLLMCompletionProgram.from_defaults(
    output_cls=TickerList,
    image_documents=image_documents,
    prompt_template_str=prompt_template_str,
    multi_modal_llm=anthropic_mm_llm,
    verbose=True,
)
```

Here `TickerList` is the Pydantic output class, `image_documents` holds the loaded image, and `prompt_template_str` is the prompt. The `max_tokens` value is set on the LLM object in this example.